**Claude Opus 5, C#, thinking disabled, effort `max`: 400 error. Why?**

That combination isn't allowed. Claude Opus 5 accepts `ThinkingConfigDisabled`, the Anthropic C# SDK class that turns thinking off, only when effort is `high` or lower. Pair it with `xhigh` or `max` and the Claude API answers with a 400.

You can fix the request in either direction. If having no thinking matters more, bring `OutputConfig.Effort` down to `high` or below; `high` is the Claude Opus 5 default. If you need `xhigh` or `max`, drop `ThinkingConfigDisabled` and either omit `Thinking` or send `ThinkingConfigAdaptive`. Both run adaptive thinking on Claude Opus 5, where the model decides when and how much to think.